Each winter a seed company regenerates growing guides for thousands of plant varieties. A script loops through them one request at a time on Claude Fable 5.1, and nobody reads the results until the catalog goes to print. The guides are long, so most of the bill is generated text.

The Batch API fits this job, because its requests are 50% off. On Claude Fable 5.1 the discount covers input tokens and output tokens alike, which matters when output dominates the spend. The base prices of $10 and $50 per million tokens become $5 for input and $25 for output.

Suppose the run uses 2 million input tokens and 10 million output tokens. At base prices that is $20 plus $500, or $520. Submitted to `claude-fable-5-1` through the Batch API, it is $10 plus $250, or $260.